**A few thousand tokens for a ~200k-token context**

Closing a context of ~200k tokens can appear as only a few thousand tokens in the `usage.iterations` array of the Claude beta Messages API. The gap exists because the count covers the server-side request that summarizes the closing context, not the context that gets compacted away. Such a figure is therefore no basis for computing the context window size, and that warning still applies when it occupies the final position in the array. The item that behaves this way is the `compaction` entry.